**Frequently asked questions: instrumenting an application with Claude Platform SDK tracing**

*Is SDK tracing the only way to get OpenTelemetry traces for Claude Platform?*
No. It is one of two options, and API tracing is the other. A comparison of what each one covers is in the overview at `https://platform.claude.com/docs/en/manage-claude/opentelemetry.md`.

*What does setup involve?*
Two pieces, both specific to your programming language: running an install command and setting up a tracer provider, the OpenTelemetry object that supplies tracers to your code. Take the install command for your own language from `https://platform.claude.com/docs/en/manage-claude/opentelemetry/sdk.md`.

*How is it configured afterward?*
Through SDK options and through environment variables. The same SDK tracing page lists both.

*Where are content modes explained?*
In the overview, together with their limits. The overview also shows example traces and gives the rules for token counting, so consult it when interpreting token figures in a trace.

*How do I learn what a particular span contains?*
A span is one recorded operation inside a trace. The span reference at `https://platform.claude.com/docs/en/api/opentelemetry/spans.md` names every span, shows which spans are parents or children of which, and lists each span's attributes.

*I read about `traceparent` propagation. Where is it described?*
It is a capability of API tracing, described at `https://platform.claude.com/docs/en/manage-claude/opentelemetry/api.md`. API tracing also comes with delivery rules, limits and delivery errors of its own, and that page explains them.